A code reviewer on a used-car price advisor asks why the failure handling covers the dealership's stock function but ignores online lookups. She suggests sending Claude an error flag whenever a web search breaks.

No such message belongs in the app. Web search is a server tool in the Claude API, which means Claude runs it internally. Developers don't send `is_error` results for server tools. When one hits an error, such as a network issue during a search, the API returns the error inside that tool's result block. In most cases Claude (the advisor uses `claude-opus-5-6`) then continues with another approach or an explanation for the user.

The stock function is a client tool, run by the app's own code, so its failures do need a `tool_result` block with `is_error` set to `true`.